**Q: Two small annoyances in Claude Code: history search missed things I had pasted, and sessions I began with a slash command had no name. Has either been addressed?**

Both were improved in Claude Code 2.1.314. In prompt history, Ctrl+R now matches text inside collapsed `[Pasted text]` pills, the placeholders that stand in for pasted content. A phrase that appears only inside such a paste can now be found by the search. For session auto-titles, a session that starts with a skill or with a prompt-based command such as `/security-review` now gets its title from that skill or command. Before this release, a session that began that way stayed untitled.